**Is there a dry run that tells me how big my Claude prompt is?**

*My script pastes long transcripts into Claude requests, and I only learn the size after the call finishes. Can I check first?*

Yes. Claude Platform calls this token counting, and the endpoint that serves it is `/v1/messages/count_tokens`. You send the same structured inputs you would use to create a message, and you get back the total number of input tokens before the real request goes out. In the Python SDK the method is `client.messages.count_tokens`:

```python
import anthropic

client = anthropic.Anthropic()

response = client.messages.count_tokens(
    model="claude-opus-5-6",
    messages=[{"role": "user", "content": "Summarize this transcript: ..."}],
)

print(response.json())
```

The response holds an `input_tokens` value. Treat it as an estimate, because the actual count at message creation might differ by a small amount.